**Which key does which job on a self-hosted Claude Managed Agents server**

Applications that call a self-hosted Claude Managed Agents server started with Docker Compose send the server API key, stored in `.env` as `CMA_SERVER__API_KEY`. The server makes its own model calls with a different key, your Claude (Developer) API key, which goes in `ANTHROPIC_API_KEY`. Secrets that the server stores are encrypted with `CMA_STORE__CREDENTIALS_ENCRYPTION_KEY`. For PostgreSQL, the password lives in `CMA_PG_PASSWORD`, and the role name, required for the stack to start, lives in `CMA_PG_USER`.